Accounting for a declined request and its retry does not always mean matching up two separate responses. In one way of falling back on Claude Platform, a single response shows each attempt, so the developer finds the declined attempt and the later one together. One response does not mean one charge, because the retry is added to any charge for the refusal. The approach that reports attempts this way is server-side fallback.